**Applying an edited `values.yaml` to a running tunnel**

An operator has raised the replica count, changed a NetworkPolicy setting or edited a route for a Claude Platform MCP tunnel (research preview) running on Kubernetes. Those day-to-day changes take effect by passing the edited values file to Helm along with an explicit chart release, here 2.1.0. Omitting the release risks pulling a newer Anthropic chart by surprise, so `helm upgrade` always carries `--version`.

```bash
helm upgrade mcp-tunnel oci://us-docker.pkg.dev/anthropic-public-registry/charts/mcp-tunnel \
  --version 2.1.0 -n mcp-tunnel -f values.yaml
```